Adding an example to match and asking for uncertainty flags are two ways to improve a draft from Claude Cowork. For the first, drop an example you like into the working folder, the folder Cowork reads from, and Cowork matches its structure and voice. For the second, add "flag anything you're not confident about" to the prompt, which tells you where to look first when you review the draft.